**Q: A colleague says `k12-lesson-differentiation` lets below-level students cite fewer pieces of evidence than everyone else. Is she right?**

She is, under one condition. The ELA reference of Anthropic's `k12-lesson-differentiation` skill lists a reduced number of required text-evidence examples as an acceptable scaffold for below-level students, provided the task type is preserved. Its example is asking a student to find 1 example instead of 3. The student is still finding evidence in the text, and only the quantity changes. Switching the student to a different task type is not allowed under this scaffold.